Rejecting a checkpoint for carrying only an ECDSA signature is premature before February 12, 2027. Up to that day, a verifier you built for the beta Access Transparency transparency log should still pass such a checkpoint (the log's signed commitment to its entries). Apart from this grace window, the rule is to demand both signatures. It applies to self-maintained verifiers that can check the second algorithm, ML-DSA-65, which the Compliance API labels `ml_dsa_65`.